At a manufacturing company, Carlos has two access problems with Model Context Protocol (MCP) servers. A nightly job must authenticate as one machine talking to another, and the IT department wants to control access from one central place.

Both needs are covered by MCP extensions in the `modelcontextprotocol/ext-auth` repository, which holds supplementary authorization mechanisms beyond the core specification. OAuth Client Credentials provides the OAuth 2.0 client credentials flow for machine-to-machine authentication, which suits the nightly job. Enterprise-Managed Authorization is a framework for enterprise environments requiring centralized access control, which suits the IT request. Both extensions are at the Stable stage, meaning their behavior is fixed within a protocol revision. Like all MCP extensions, they are optional additions rather than part of the core protocol.